The trade-study-report skill in Claude for Manufacturing draws on several inputs. The trade study matrix can be an Excel or Word file or be defined in conversation. Analysis results are supplied per option, and requirements and constraints come from a Microsoft 365 requirements document. Prior trade studies provide format and precedent, while the plant's memo template is found under `## Plant context`, captured during the onboarding skill. Cost per option is NetSuite standard cost, Infor M3 last purchase price, or estimates.